`changed` is the `action` value for a Security posture attestation that was saved again with another value, on `org_security_control_attestation_updated` activities in the Activity Feed of Anthropic's Compliance API. One dated exception applies. On or before October 23, 2026 (UTC), a `changed` activity can also record a save with the same value. Such an activity has a `created_at` on or before that day, and its `status` equals its `previous_status`.